One URL builder and one error handler can serve both binary resources of the beta Access Transparency transparency log in the Compliance API. A badly formed `level`, `index` or partial-tile width draws `400`, whereas a well-formed position past the current tree size draws `404`. Large trees use indexes like `x001/234`, and partial tiles end in `.p/{width}`. Hash tiles and entry bundles behave alike here because both follow tlog-tiles addressing.